Anthropic's 2026 Agentic Coding Trends Report predicts that the task horizons of agents, meaning how long they work on a task, will expand from minutes to days or weeks, with periodic human checkpoints. It expects long-running agents to plan, iterate and refine across dozens of work sessions. Along the way they are predicted to adapt to discoveries, recover from failures and maintain coherent state throughout complex projects.